**Q: I'm guessing Adalat AI didn't choose Claude on summary quality alone, given that it works with courts. Was data privacy part of the decision?**

It was. Arghya Bhattacharya, co-founder and CTO of the legal-tech nonprofit Adalat AI, said in Anthropic's case study: "We chose Claude in part because Anthropic's approach to data handling and privacy aligned with the trust standards we need to maintain with our government and judicial partners." He explained the stakes this way: "In our world, institutional trust compounds slowly and collapses quickly." His words "in part" show that privacy was one reason among others. Adalat AI had also evaluated multiple models before selecting Claude Sonnet 4.5 and Haiku 4.5, and Bhattacharya credited Claude with summaries that were faithful and readable for non-lawyers.